Priya started at a logistics company last month, and her teammates keep mentioning an AI tool that fixes bugs for them. She has never tried it, she has a free hour on Friday afternoon, and she would rather watch someone use it on working software than read about it.

"Claude Code: Foundations" fits that hour. It is an on-demand webinar, so she can watch it on Friday without waiting for a scheduled date, and it runs for one hour. Anthropic's Claude Code specialist team presents it as a hands-on introduction for people who are new to Claude Code, Anthropic's agentic coding tool. Live demos appear throughout the session, and they are run against a real service, so Priya sees the tool at work on real code.